# Review comments on a Claude Code plugin manifest

These comments cover a pull request that adds `.claude-plugin/plugin.json`, the manifest of a new Claude Code plugin. Each one quotes what `claude plugin validate` printed.

**1. The name.** The output says `Plugin name "<name>" is reserved: it passes as one of Anthropic's own`. The `name` you chose is on the reserved list. Please rename the plugin after what it does.

**2. The `engines` value.** The manifest has this:

```json
{ "engines": { "claude-code": "recent" } }
```

Claude Code can't read that as a semver range, so the validator prints `Must be a version range such as ">=2.1.0"; got "<value>". It will be ignored at load time.` Give it a range of Claude Code versions:

```json
{ "engines": { "claude-code": ">=2.1.0" } }
```

**3. The `skills` entry.** It points at `skills/review/SKILL.md`, which triggers `Path is a file; skills entries must be directories containing SKILL.md`. Use the parent directory, `skills/review`. For a `SKILL.md` at the plugin root, the entry would be `.`.

**4. The component path `../shared-utils`.** It leaves the plugin directory, hence `Path contains ".." which could be a path traversal attempt: <path>`. Keep component paths inside the plugin root.

**5. The `commands` path.** That directory isn't in the repository, and the validator reports `Path not found: <path>. The runtime loader will report this as a load failure.` Create the directory or correct the path.

**6. The extra field.** `Unknown field '<key>'` means the schema doesn't define it. Delete it, or use the name the message suggests. This is a warning that fails validation only with `--strict`, and Claude Code ignores the field at load time.